Can a session that broke after a rollback be recovered? In self-hosted Claude Managed Agents rolled back to 0.16.x or earlier, the answer is yes when every turn fails with the text `the model request failed with status 400` (providers other than the Claude API) or `The block is bound to a different conversation` (Claude API). Both are forms of `model_request_failed_error`, and the session can resume once you upgrade again. Use a new session in the meantime. The answer is no for a session that reports `unknown_error`.